**Incognito chats and Model Improvement in Claude**

Incognito chats on Claude Free, Pro and Max are not used to improve Claude. This holds even when the user has enabled Model Improvement, the privacy setting that allows Anthropic to use chats or coding sessions to help improve Claude. Anthropic adds a caveat: conversations flagged by its safety classifiers may still be used to improve internal trust and safety models, detect harmful content, enforce its policies, or advance its safety research.